Before a thesis committee meeting, a doctoral candidate asks whether a full planning exercise is worth the interruption, how long it takes, and what he would have in hand afterward. The Skill 9 Meta-Framework of the scientific-problem-selection skill, in Anthropic's bio-research plugin, answers in its closing words. It admits that the complete workflow through Skills 1-8 is substantial, but says each step builds on the last.

It puts the effort at about 2 weeks of intensive planning. Four kinds of output result: comprehensive documentation, clear decision criteria, communication materials, and living documents, which are files kept up to date for ongoing guidance. The communication materials include a 3-slide presentation, a 1-page summary and an elevator pitch. For a committee meeting, the framework suggests presenting the 3-slide deck from Skill 8 and walking through the decision tree from Skill 5.